Sofia works on developer tooling at a publishing house. Teams keep sending her tickets to add a domain to their Claude setup, and before adding one she checks by hand whether it is already there.

A short Rust program can do both steps with the Anthropic Rust SDK. The domains of a Claude Tag bundle are a beta organization resource reached through `client.beta().organization().claude_tag().bundles().domains()`. The check is `list(DomainListParams)`, a `GET` that returns `Page<BetaClaudeTagBundleDomain>`. The addition is `create(DomainCreateParams)`, a `POST` that returns a `BetaClaudeTagBundleDomain`. Both calls share one path, `/v1/organizations/claude_tag/bundles/{bundle_id}/domains`, where `{bundle_id}` identifies the bundle that the domains belong to.

```rust
// params is a DomainCreateParams
let domain = client
    .beta()
    .organization()
    .claude_tag()
    .bundles()
    .domains()
    .create(params)
    .await;
```